An Excel chart moved onto a pitch deck slide should end up readable, undistorted and large enough for its space. The data tables behind the chart stay out of the slide, the chart is scaled up from thumbnail size until it fills its designated area, its aspect ratio is preserved, and its data labels, legends and axis labels are checked for legibility. The procedure is listed under "Pasting Charts from Excel" in `formatting-standards.md`, in the Pitch Agent's pitch-deck skill in anthropics/financial-services.